The `result` field on a `span.outcome_evaluation_end` event in Claude Managed Agents (beta) says what follows an evaluation cycle, in which a grader checks the agent's work against the outcome's rubric. It takes one of five values: `satisfied`, `needs_revision`, `max_iterations_reached`, `failed` or `interrupted`. With `satisfied`, the session transitions to `idle`. With `needs_revision`, the agent starts a new iteration cycle.